An AI performance marketer that works like a member of the user's team is how one Claude marketplace listing characterizes its product. The field it names is search engine marketing, shortened to SEM, and the campaigns run on Google Ads and Microsoft Advertising (Bing Ads). That self-description belongs to the plugin called Adspirer Search Ads.